Under the icd10-cm-skill, part of Anthropic's Claude for Healthcare plugin, the first-listed diagnosis on an outpatient claim is the reason for the visit. When the visit is itself for aftercare, screening or follow-up, the Z-code (an ICD-10-CM code beginning with Z) takes that position. The skill's examples are orthopedic aftercare or hardware removal (Z47.x), suture removal (Z48.02) and a scheduled wellness exam (Z00.0x). Wellness-exam codes carry a limit: Z00.0x belongs only on an actual scheduled physical and stays off a problem-focused visit.